**Q: I'm new to this, so bear with me. I was reading about the duplicate-finding command in the Claude Code repository and wondered whether it goes hunting on every single issue, or whether some get skipped?**

Some get skipped. The dedupe command (`.claude/commands/dedupe.md` in anthropics/claude-code) opens with a check, which Claude hands to an agent. The agent looks at whether the GitHub issue:

- is closed;
- does not need to be deduped, for example because it is broad product feedback without a specific solution, or positive feedback;
- already has a duplicates comment that Claude made earlier.

Any one of these is enough, and the instruction in that case is "If so, do not proceed." An issue that only praises a feature, for instance, would be stopped at this first step, before any search for duplicates begins.